The rules for Bundle instructions govern the text sent when a Claude Tag Bundle's instructions are replaced. A Bundle is a named set of access with optional instructions for Claude, attached to Slack channels or workspaces. Any replacement text has to follow those rules. After the update, sessions that were already running don't receive the new text; only later sessions do. Updates go through the Claude Tag API, in beta for Claude Enterprise organizations only.